# Worked example: setting up a repository for Slack-started Claude Code work

A team on the Team plan wants Claude to pick up tasks from Slack through Claude Tag. Developers also run Claude Code locally on the same repository, and dependencies must be installed in both places.

**Step 1: Decide whether Slack needs its own kind of environment.** It doesn't. When Claude starts a session from Slack, that session runs in the same cloud environments as any other Claude Code cloud session. A cloud environment holds network access, environment variables, network secrets, and a setup script. The team sets the environment that its Claude Tag channel uses.

**Step 2: Put the install step where both kinds of session see it.** The team commits a SessionStart hook in the repository's `.claude/settings.json`. Hooks of this kind are repo-committed setup that runs locally and in the cloud. The install commands need to reach package registries, so the hook would fail under **None** network access.

**Step 3: Cover the cases the hook misses.** Some of the team's work spans two repositories, and some happens in a project's cloud threads. An Anthropic-hosted session with several repositories doesn't load hooks from any repository's `.claude/settings.json`, and a project's cloud threads don't run them either. Because the team's environment is Anthropic-hosted, it installs dependencies for those sessions with a setup script.

**Step 4: Identify where organization policy lives.** A developer asks whether company policy should go in the same commit. Claude Code has a separate feature for it, server-managed settings, which deliver organization policy from the admin console.